**Q: With tool clearing on the Claude API, do I have to decide in my own loop when to delete old results?**

No, you set a token threshold and the API handles the timing. The `clear_tool_uses` context edit is trigger-based: once the conversation crosses the threshold, the Claude API clears the older matching blocks before the request reaches the model. It's a beta feature, so the Python SDK call goes through `client.beta` (`MODEL`, `tools` and `messages` are your own):

```python
r = client.beta.messages.create(
    model=MODEL,
    max_tokens=2048,
    tools=tools,
    messages=messages,
    betas=["context-management-2025-06-27"],
    context_management={
        "edits": [
            {
                "type": "clear_tool_uses_20250919",
                "trigger": {"type": "input_tokens", "value": 150_000},
                "keep": {"type": "tool_uses", "value": 1},
            },
        ]
    },
)
```

Choose a high trigger, because each clear invalidates the prompt cache from the edited point forward.